**I've been looking at the Session Notes plugin for Claude Code, and I assumed that whatever I type into its notepad gets passed along to Claude as extra context. Have I got that right?**

No, it works the other way. The Claude marketplace listing for Session Notes says the notes are "saved as a plain file on your computer and never sent to Claude". The plugin gives each Claude Code session a private notepad, available through `/notes`, and what you write there is stored on your own machine in an ordinary file. Because the listing states that Claude never receives the notes, the notepad is for your own reference and is not a way to hand Claude instructions or background.